A service that should abandon a slow attempt after one minute, yet give one heavier call two minutes, needs both a client default and a per-call override. The Anthropic TypeScript SDK otherwise allows 10 minutes per attempt. Both changes are written in milliseconds:

```typescript
const client = new Anthropic({ timeout: 60 * 1000 }); // every request

await client.messages.create(
  {
    max_tokens: 1024,
    messages: [{ role: "user", content: "Draft a project summary." }],
    model: "claude-opus-5-6"
  },
  { timeout: 120 * 1000 } // this call only
);
```

The option used at both levels is `timeout`. It comes with a side effect: once it is set, the SDK no longer refuses non-streaming requests that it estimates to be too long.